To work out which data handling terms govern server-side clearing in a Claude API call, check whether the call goes to `/v1/messages` and uses `context_management`. If so, it is zero data retention (ZDR) eligible, with Covered Models under restrictions, and it lacks HIPAA eligibility. The clearing of tool uses and of thinking in such a call happens in real time. These are the terms of context editing, the beta feature that requires the header `context-management-2025-06-27`.